Under the ap-processor skill in Anthropic's Small Business plugin, Claude is told to check for duplicates before it codes any bill. The match key is vendor plus invoice number. When two items match, such as an emailed invoice and a line on the vendor's statement, Claude is to flag the pair, name both sources, and leave the confirmation to the business owner. The skill also sets a flat rule: "Statements never create entries on their own."